Claude Platform on AWS offers zero data retention (ZDR) on request, as does Claude Models on Google Cloud (Anthropic managed). On both, Anthropic is the data processor and the data retention policy is identical to that of the first-party Claude API. The contact for a ZDR request on either platform is your Anthropic account representative. ZDR is enabled per organization, so it does not automatically extend to other organizations under the same account.